**What to run before committing to claude-for-msft-365-install**

Before a commit, a contributor to Anthropic's claude-for-msft-365-install plugin needs the manifests linted and the pre-commit hook in place that raises the patch version in `.claude-plugin/plugin.json`. One command does both, since it installs that hook by itself, provided it is started at the repository root and not inside the plugin folder:

```bash
python3 scripts/check.py
```

A shell script is additionally passed through `bash -n claude-for-msft-365-install/scripts/<script>.sh`. Together these two steps make up what the plugin's `verify` skill calls the lint gate.